Returning customers of a bicycle-fitting shop expect its assistant to recall their saddle height and frame size. The developer attached a store of notes and searched the sandbox for a folder holding them, with no result.

No such folder exists in Claude Managed Agents on Amazon Bedrock (beta), since a memory store isn't mounted as a directory there. The agent reaches the store through the memory toolset, so the fix is to add `memory_toolset_20261030` to the agent's tools.

One default deserves a decision before launch. With no permission policy set in the toolset's `default_config`, the memory toolset gets `always_allow`, and the agent can write and also delete memories without approval. A shop that wants staff to confirm those calls sets the toolset's `default_config.permission_policy` to `{"type": "always_ask"}`.